# Shared tool types in the claude-quickstarts macOS computer-use demo

Every computer-use and browser-use tool in the claude-quickstarts computer-use-best-practices project is specified in `computer_use/tools/`, and two files there hold the common pieces. Helpers for image and document content blocks, along with the `ToolResult` type, belong to `result.py`. A reader looking for the abstract base class named `Tool`, or for `ToolCollection`, will find both defined in `base.py`.